**How an AWS KMS key policy refers to a Claude workspace**

Limiting a customer-managed encryption key (CMEK) in AWS KMS to certain Claude Platform workspaces requires a way to say which workspaces are meant. The key policy condition does this with one value per workspace, called the compartment ID. Before editing the policy, collect that value for every workspace that uses the key, because a workspace whose compartment ID isn't listed can't use it.